When just one version of a skill is needed on the Claude platform, the request is a GET to that version's own path. The skill's identifier goes in place of `{skill_id}`, and the version goes in place of `{version}`:

```
GET /v1/skills/{skill_id}/versions/{version}
```

A DELETE request to this identical path deletes the version instead. The GET form is the beta Skills API operation called Get Skill Version.